`RIVET_STATE_STORE_SECRET` is the state store signing secret in the Rivet SDK reference of the partner-built Zoom plugin for Claude. It is needed only for User OAuth. The value does not come from the Zoom App Marketplace: the developer generates it and should store it in a secret manager. In the plugin's example `.env` file the key appears with a placeholder to be replaced:

```env
RIVET_STATE_STORE_SECRET="replace-me"
```